Thirty to 60 minutes is how long a human coach at Wondr Health historically spent onboarding a participant into the company's weight management program. Anthropic's Wondr Health case study reports that this became a guided conversation lasting 10 minutes, and that the coaching relationship which follows was not cut short by the change. The tool credited with the reduction is Wonda, Wondr's AI coaching layer powered by Claude.